Two kinds of identity provider need a redirect URI other than the standard `http://127.0.0.1/callback` for terminal login to a self-hosted Claude Managed Agents server. Microsoft Entra ID is registered with `http://localhost/callback`. Providers that require a port are registered with a fixed one, for instance `http://127.0.0.1:8123/callback`. Developers then extend the command `./cma-server-admin login https://cma.example.com` with the flag that corresponds to the registered URI. That flag is `-listen`, written `-listen localhost:0` for Entra ID and `-listen 127.0.0.1:8123` for the fixed-port example.